**jq's `// empty` in a Bash status line for Claude Code**

`// empty` in a jq filter produces no output when `rate_limits` is absent from the JSON that Claude Code pipes to a status line script. That object exists only for claude.ai Pro, Max, and Ultra subscribers or behind a Claude apps gateway with spend limits, and only after the first API response. An empty result lets Bash test `[ -n "$FIVE_H" ]` before adding the `5h:` segment:

```bash
FIVE_H=$(echo "$input" | jq -r '.rate_limits.five_hour.used_percentage // empty')

LIMITS=""
[ -n "$FIVE_H" ] && LIMITS="5h: $(printf '%.0f' "$FIVE_H")%"
```